Three things go in and one number comes out when a TypeScript program asks the Claude API how many input tokens a request contains. The inputs are the model ID, the conversation array and the system prompt, passed as `model`, `messages` and `system`. The number is read from `input_tokens` on the response. The SDK method with this shape is `client.messages.countTokens`.

```typescript
const result = await client.messages.countTokens({
  model: "claude-opus-5-6",
  messages: [{ role: "user", content: "How do I read a JSON file?" }],
  system: "You are a helpful coding assistant.",
});
console.log(result.input_tokens);
```